**Skills and subagents: which context each uses**

A skill in Claude Code adds knowledge to the current conversation. When it activates, its instructions join the existing context. A subagent works another way: it runs in a separate context that is isolated from the main conversation. There it receives a task, works on that task independently, and returns its results.